An architecture firm's agents produce cost spreadsheets that staff fetch from an internal portal. The portal started retrieving them through a feature adopted on self-hosted Claude Managed Agents 0.20.0, and the developer now has to redeploy an older release without stranding those spreadsheets.

The feature is the Files API, which clients use with the `self-hosted-files-2026-12-09` beta. The old release can't serve those outputs, and it can refuse the beta. While 0.20.0 is still running, the developer works in this order:

1. Stop giving agents work.
2. Let sessions finish.
3. Download the outputs that the firm needs.
4. Have clients, including the portal, stop sending the `self-hosted-files-2026-12-09` beta.

The downloads come before the rollback because 0.20.0 is the release that can still serve them.